**Changed our minds after deleting the CloudFormation stack. I'll just redeploy the same template and Anthropic can write to the bucket again, yes?**

No. For a customer-owned Amazon S3 bucket under Enterprise Frontier Safeguards (EFS, in beta), deploying the CloudFormation template again doesn't restore Anthropic's access. Contact your Anthropic account team before you select that bucket for a workspace.

Terraform is different here: after the roles and their policies have been removed, a later apply creates the roles again. Whichever tool you used, don't select the bucket for a workspace while its IAM roles are missing.